**A feature flag controls our advisor `caching` field per request. Any danger?**

*The flag can flip while a conversation is still going.*

Yes, two of them. In the advisor tool (beta, Messages API), `caching` on the `advisor_20260301` tool definition enables prompt caching of the advisor model's transcript. Switching it off and on within a conversation causes cache misses. Each switch is also an edit to the request's `tools`, and that edit can make the next request return a 400 error.

Read the flag once when a conversation starts, store the result, and send the same value on every request until the conversation ends. As a guide for that choice, enable caching for long agent loops and keep it off for short tasks.